**Connectors API availability**

Connectors API access is in beta for Claude Enterprise organizations, and organizations with HIPAA readiness enabled can't use it. The API is a component of the Admin API, not the Compliance API, and it covers two kinds of data: the organization's connectors and the requests members make for connectors. Its read endpoints accept a Compliance Access Key directly if that key has `read:compliance_org_data` and the Compliance API is on.